**Our services span PHP, C# and Python. I need a cheat sheet for the names of the fields that handle mismatched thinking.**

The Claude SDKs spell the same three thinking-binding fields in different casing. Java and PHP use camelCase, C# and Go use PascalCase, and Python uses snake_case:

| Python | Java, PHP | C#, Go |
| --- | --- | --- |
| `block_binding` | `blockBinding` | `BlockBinding` |
| `prefix_mismatch_behavior` | `prefixMismatchBehavior` | `PrefixMismatchBehavior` |
| `input_transformations` | `inputTransformations` | `InputTransformations` |

The first is an object inside the thinking config. The second sits within it and chooses `"error"` or `"drop_block"` for a thinking block that fails the prefix check against its conversation; it needs the `thinking-binding-controls-2026-08-01` beta header. The third is the response array listing dropped blocks. On Claude Sonnet 5.5 and Claude Haiku 5.5, the binding object works only with adaptive thinking.